**`tool_set_changed` caused by stripping tools from a capture**

`tool_set_changed` is the break that appears when the `tools` in a Claude API request differ from those recorded in a replayed thinking block's `signature`. On models with preserved thinking, such as Claude Fable 5.2 and Claude Haiku 5.5, the tool set is part of what the check compares. Removing a tool from captured requests to prevent tool calls during a replay turns every request into this break and invalidates the test. Keep the tools in place and set `tool_choice` to `none` instead.